Suppose a fix to your Claude Enterprise MCP tunnel can't wait, yet Helm refuses the chart with a digest mismatch even though your version and digest match your records or the MCP tunnel releases list. Contact your Anthropic account team about the `chart reference digest mismatch` error. In the meantime, the change can proceed with a chart address that keeps your verified digest and drops the version: delete the `:<chart-version>` part.